**Our ingress caps requests at 100 MB and five minutes. Fine for agent file uploads?**

*The same caps cover every internal service, and self-hosted Claude Managed Agents is about to join them with the Files API switched on.*

Both caps are too tight for the upload route. Clients upload to the Files API, which is in preview on self-hosted servers, through `POST /v1/files`, and those uploads can be large and slow. On that route, the proxy has to accept bodies of 500 MB and let a single request run for 50 minutes. Your current settings fall short on size and on duration, so raise the two together. While you're editing the route, turn off buffering and make the idle timeout longer than 10 minutes.